**Five tools with the `givebutter_` prefix**

Five tool names appear together in one Claude marketplace listing: `givebutter_query`, `givebutter_who_am_i`, `givebutter_widget_helper`, `givebutter_help_center` and `givebutter_load_entity_context`. Anyone who meets one of these identifiers in Claude is looking at part of a single integration for nonprofits' fundraising and donor data. That integration is the Givebutter app for Claude, which links Claude with an account on the Givebutter platform.